Deal support is Hannah's job at a logistics company, and she works from two systems: one that tracks contracts and one that holds customer accounts. Looking through her new plugin's connector list, she finds a dash where she expected a ready-made connection for each.

The dash is accurate. The Legal Productivity Plugin in Anthropic's knowledge-work-plugins repository includes no MCP server for `~~CLM` (contract lifecycle management) or for `~~CRM` (customer relationship management). These placeholders stand for whatever tool the user connects in each category. The plugin lists Ironclad and Agiloft as options for CLM, and Salesforce and HubSpot as options for CRM. They are the only two of its nine categories without an included server. To fill them, Hannah connects an MCP server for each system herself, and any MCP server in the category works.